**Is there a ready-made format for confirming we received a bug report?**

The `/draft-response` skill in Anthropic's customer-support plugin includes a fill-in template, "Acknowledging a Bug Report." It thanks the customer, names the specific impact, and confirms escalation to engineering at a stated priority level. Bracketed text marks what to fill in, as this excerpt shows:

```
I've confirmed the issue and escalated it to our engineering team as a
[priority level]. Here's what we know so far:
- [What's happening]
- [What's causing it, if known]
- [Workaround, if available]

I'll update you by [specific date/time] with a resolution timeline.
```

The cause is listed only if known and the workaround only if available. The dated promise is for an update that carries a resolution timeline.